Managing Mergify directly from the terminal is the job of a plugin in the Claude marketplace. It does this by providing skills built for the Mergify CLI, which is Mergify's command-line tool. The plugin shares its name with the product it serves: it is called Mergify, and its listing credits Mergify itself as the maker.